Two engineering groups at a farm-equipment dealer run on different clouds: parts ordering lives on AWS, field service on Google Cloud. Both want an agent that calls outside tool servers, and the lead needs to know where that is offered and how mature it is.

The feature is the MCP connector of Claude Managed Agents, which links agents to Model Context Protocol (MCP) servers. Its status is beta, and its beta header is `managed-agents-2026-04-01`. Four platforms offer it, each in beta:

- Claude API
- Amazon Bedrock
- Claude Platform on AWS
- Claude Models on Google Cloud (Anthropic managed)

Both groups are therefore covered. The AWS group should note that Amazon Bedrock and Claude Platform on AWS are separate entries, and that Bedrock has its own rules: AgentCore Gateways stand in for server URLs, and the default permission policy is different.